**Q: Porting our EFS storage tooling from Go to Rust. Searching the error string for `error_code` now finds nothing. Why?**

The Anthropic Rust SDK builds its error text differently. When the Admin API refuses a customer-owned storage request for Enterprise Frontier Safeguards (EFS, in beta), the Rust error's text doesn't include the response body, so there is nothing in the string to search. Call `error_code()` on the API error to read the code.

Your Go version worked because that SDK's error text holds the whole response body, including `error.details.error_code`. The Python, TypeScript, C#, Java, PHP and Ruby SDKs behave like Go. In Rust, also turn on the Admin API methods:

```bash
cargo add anthropic --features admin
```